A staff trainer at a regional library is planning a session on working with Claude. Her outline covers writing prompts and little else, and a colleague asks what it says about owning the results.

AI Fluency fills that gap. It is Anthropic's effort to help professionals build practical, responsible approaches to collaborating with AI. One key component is writing AI diligence statements and taking full responsibility for AI's outputs. Such a statement works like a methods section: it explains what AI did, what the person did, and how the result was verified. The trainer can add an exercise in which each attendee writes one for a recent task and affirms responsibility for the final product. Making the practice normal helps people form intentional relationships with AI use across many settings. Claude Academy has more AI Fluency material for her to draw on.